An IT administrator at a growing architecture firm keeps an internal staff directory and wants it to follow changes to the firm's Zoom account without manual updates. He asks which account changes he can listen for.

Five user events cover it, according to the WebSockets event reference in the Zoom plugin, a partner-built Claude plugin in Anthropic's knowledge-work-plugins repository. `user.created` is triggered when a new user is added to the account, and `user.updated` when user details are changed. `user.deleted` fires when a user is removed from the account. The last two concern a user's state: `user.deactivated` fires when a user is deactivated, and `user.activated` when a user is activated.

Since deactivation and removal arrive as different events, he can mark an entry inactive on `user.deactivated` and drop it on `user.deleted`.